Getting a memo that fits the decision at hand starts with saying which company is being evaluated, which metrics matter, and what format the result should take. Those are the details to give Claude when requesting an investment memo. In an example from Claude Academy, the analyst assigns 12 quarters of financials to Daloopa and competitor research to Kensho, spells out each calculation to run, and names every section wanted in the Word document. Pulling data this way draws on Claude Enterprise capabilities, and existing licenses or subscriptions with the data providers may be needed.